Ten minutes before a demo, a solo founder wants a few fast tests to see whether the Zoom meeting inside her tutoring web app basically works. The Zoom plugin in Anthropic's knowledge-work-plugins repository offers three, called "Quick Probes", in its Meeting SDK Web Component View preflight runbook:

- Init/auth, meaning SDK initialization and authentication, succeeds before any join/start attempt.
- The join/start flow completes once on the target platform without stale state.
- Core media controls (audio, video, share) respond to expected events.

She first confirms that initialization and authentication finish before the app tries to enter the meeting. Next she runs one full join or start on the platform she is targeting and watches for leftover state. Last, she tries audio, video and share. The runbook places these probes just ahead of its fast decision tree for specific failures.